**Architecture decision record: a billing reconciliation agent that must halt when a tool fails**

*Context.* A nightly job uses Claude and the SDK tool runner (beta), the helper that runs tools when Claude calls them and sends back the results. By default the runner passes a tool error to Claude as a tool result with `is_error: true`, and the loop goes on. This job has to stop instead, so the code must see tool results before Claude receives them.

*Options by SDK.*

- Python: `runner.generate_tool_call_response()` returns the results inside the loop.
- TypeScript: `runner.generateToolResponse()` does the same.
- Ruby: no hook returns results, but after `runner.next_message` they are the last entry in `runner.params[:messages]`, still unsent.
- C#, Go, Java and PHP: these runners currently expose no hook for it.
- Rust: there is no tool runner, so the manual loop is the route.

*Rejected.* Go converts an error returned from a handler into an `is_error: true` result internally, and intercepting it is not currently supported. A Go handler can only handle the error itself and return a result. Java behaves similarly: an exception from a tool's function becomes an error result automatically, and catching it inside the function to return custom content controls the wording. Neither lets the loop inspect the result.

*Decision.* The billing service is already written in Ruby, so it steps the runner:

```ruby
loop do
  message = runner.next_message
  break unless message

  last = runner.params[:messages].last
  if last && last[:role] == :user && last[:content].is_a?(Array)
    last[:content].each do |block|
      if block[:type] == :tool_result && block[:is_error]
        raise "Tool failed: #{block[:content]}"
      end
    end
  end

  break if message.stop_reason != :tool_use
end
```

*Consequence.* The tools of the failing turn have already run when the check happens, but the raised exception ends the job before the next request carries their results to Claude.